**Since `integrate_cross_system` sits in the scvi-tools skill's sysVI reference, I assume it trains a SysVI model?**

It does not. In that reference (bio-research plugin, anthropics/knowledge-work-plugins), the function trains `scvi.model.SCVI` with `n_layers=2`, for up to 300 epochs with early stopping. The system, meaning the technology each dataset came from, enters as a categorical covariate through `categorical_covariate_keys=[system_key]`. The within-system `batch_key` is used only if that column exists in `adata.obs`; otherwise it is `None`.

```python
scvi.model.SCVI.setup_anndata(
    adata,
    layer="counts",
    batch_key=batch_key if batch_key in adata.obs else None,
    categorical_covariate_keys=[system_key]
)

model = scvi.model.SCVI(adata, n_latent=n_latent, n_layers=2)
model.train(max_epochs=300, early_stopping=True)
```